**If I delete an SSH connection in Claude Desktop on Windows, does the saved password go with it?**

Yes, with one exception. Removing a connection for an SSH remote session also deletes its saved password, unless another connection in the app has the same **SSH host** and **SSH port**. If you keep two connections to the same host and port and remove one, the password stays.

You can also delete the password directly. Hover over the connection in the environment picker, click its gear icon, click **Edit connection…** if it appears, and then click **Forget** next to **Password saved**.